**Which reads estate-and-tax-brief always dispatches**

In estate-and-tax-brief, a skill in Anthropic's Claude for Financial Advisors plugin, the CRM, estate-plan and tax reads go out to subagents whether or not tools were found for their systems. If none were found, that part of the brief is written from the read's `NOT CONNECTED` return. A Step 4 custodian, portfolio or alts platform gets a read only where its tools were found. Dispatch stays in place even with one system connected, mainly so that every read returns as an uninterpreted block from one system, with a status that means one thing.